Claude Opus 5 thinks by default. In the Anthropic Ruby SDK, a `client.messages.create` call without `thinking:` runs adaptive thinking on this model, exactly as `{ type: "adaptive" }` would. Opus 4.8 and Opus 4.7 behaved differently, as omitting the parameter there meant no thinking. Claude Opus 5 can still have thinking turned off with `{ type: "disabled" }`, but only at effort `high` or lower; combined with `xhigh` or `max`, it returns a 400.